A portfolio manager at a pharmaceutical company complains that competitor reports reach him as long stacks of bullets, and he can't tell how one point bears on another. The synthesis phase of the asset-comps skill, in Anthropic's anthropics/life-sciences repository on GitHub, tells Claude to write its competitive map as paragraphs under headings instead. The stated reason: "A paragraph can say why one fact matters for the next. A stack of bullets can't."

Paragraphs without lists carry the analysis: the bottom line, the standard of care, competitive dynamics, and each competitor that the skill ranks at Level 1 or 2, apart from minor standard-of-care drugs. Figures that are read side by side go into tables, which compare drugs on stage, efficacy, safety, dosing and timing. Citation works the same in tables as in prose, so every figure in a cell has its own source link.